**Desktop extensions in Claude Desktop on 3P**

Desktop extensions are packaged as `.dxt` and `.mcpb` files. In Claude Desktop on 3P, where the app runs as a third-party deployment, two managed-configuration keys govern them. Both are booleans with a default of `false`, and both have existed since version 1.2581.0.

The first is `isDesktopExtensionEnabled`, shown in the app as "Allow desktop extensions". It lets Claude Desktop load desktop extensions. Left unset, it is off in a third-party deployment and on otherwise. Turning it on in a third-party deployment has a narrow effect: extensions that are already installed load, and users cannot install new ones.

Plugins can carry `.mcpb` bundles of their own, and for those bundles an unset key and an explicit `false` behave differently. Writing `false` stops plugins' `.mcpb` bundles, including the bundles in the organization's own plugins. Leaving the key unset in a third-party deployment does not stop them.

The second key is `isDesktopExtensionSignatureRequired`, shown as "Require signed extensions". It rejects desktop extensions that are not signed by a trusted publisher. Its effect on plugins is wider than the name suggests, because `true` stops the `.mcpb` bundle of every plugin, signed bundles included.

Either route to a stopped bundle has the same consequence for hooks. The hooks keep running, but a hook cannot check an action through a server that has been stopped, and by default such an action goes ahead. An administrator whose hooks check actions through a plugin's bundled server therefore loses those checks by setting `isDesktopExtensionEnabled` to `false` or `isDesktopExtensionSignatureRequired` to `true`.